Moving a concertgoer's seats needs a nod from box-office staff, so a ticketing company's agent pauses before its seat-swap function runs. The SDK executes that function, and the developer is unsure which side asks for approval and which side performs the swap.

Claude Managed Agents clients in TypeScript divide the work when they use the session tool runner (`client.beta.sessions.events.toolRunner`). The developer's event loop confirms and the runner executes. Add `agent.custom_tool_use` to the branch that already answers `"ask"` for the other tool events, and keep the swap call out of the loop:

```typescript
case "agent.custom_tool_use":
case "agent.tool_use":
case "agent.mcp_tool_use":
  if (event.evaluated_permission === "ask") {
    await client.beta.sessions.events.send(session.id, {
      events: [{
        type: "user.tool_confirmation",
        tool_use_id: event.id,
        result: (await approve(event)) ? "allow" : "deny",
      }],
    });
  }
  break;
```

`approve()` is the company's own function and returns false when nobody is watching. Install the latest SDK: an older runner can run a denied call.